Renewing with a certificate that passes the check is the fix when a server certificate you provided for a Claude Enterprise MCP tunnel falls short of a requirement. Start by checking the server certificate that's in place, and follow with the renewal. The sign that points here is in the tunnel's proxy log: `tls handshake failed`, written again with every request. A lone line with that text during a reconnect is expected and doesn't indicate a bad certificate.